# Questions students ask about `/law-student:flashcards`

These answers cover the flashcards skill in the law-student plugin of Anthropic's claude-for-legal repository.

**Should I move my cards out of Anki?**
No. The skill lists replacing Anki among the things it does not do, and it advises anyone with an existing flashcard habit to keep that habit. Its use case is a drill inside chat, with no need to switch apps.

**What happens if I skip several days?**
The missed review days compound. The skill shows what is due and nothing more, and it makes no attempt to enforce study discipline. Whether to drill is the student's decision.

**How can I see everything in a deck?**
Use `--review`. It lists all of a subject's cards grouped by bucket, the stage (new, learning, review or mastered) each card has reached. This view is handy for scanning the contents and for adjusting a card's text manually.

**When will Claude suggest new cards?**
One occasion is after outline work. When the plugin's outline-builder skill has built an outline or extended one, the flashcards skill directs Claude to offer cards generated from the new material.

**Do my flashcard results affect anything else in the plugin?**
They affect bar preparation. In the bar-prep-questions skill, bar prep subjects with poor flashcard stats are given more weight in MBE drilling.